Developers building a Zoom Video SDK app for Android, iOS, macOS or Unity have a platform-specific variant of the environment variable guidance to consult. Pointers to all four variants sit in the notes of `environment-variables.md`, the Video SDK reference that the Zoom plugin keeps under `partner-built/zoom-plugin` in the anthropics/knowledge-work-plugins repository.